**I start a lot of separate projects, and I'm tired of re-explaining our components each time. Am I right that Claude Design now carries a design system from one project to the next?**

Yes. According to Anthropic's changelog entry of June 17, 2026, Claude Design now keeps to your design system across projects, so the same components apply beyond a single piece of work. That update brought two other changes alongside it. You can edit directly on the canvas, and Claude Design connects to more of the tools you use. To bring your design system in, the command is `/design-sync`. Claude Design was in beta on paid plans at the time of that announcement.